**Q: Is there a way to launch Claude Code with all my tweaks switched off, but still logged in and usable?**

Yes, use safe mode:

```bash
claude --safe-mode
```

The session starts with your customizations disabled. That includes `CLAUDE.md`, skills, plugins, hooks, MCP servers, custom commands and agents, custom output styles, custom keybindings, auto memory, workflows, custom themes, LSP servers, and status line and file-suggestion commands.

The basics keep working normally: authentication, model selection, built-in tools, and permissions. Note that if your organization manages Claude Code, some managed configuration, such as the policy in managed settings, remains active in safe mode.